**On Amazon EKS I applied my own `runc` RuntimeClass for self-hosted Claude Managed Agents. Won't the Helm chart try to make a class too?**

There is a setting that prevents it. Once your RuntimeClass exists, add these values to `cma-values.yaml`, the sandbox values file:

```yaml
runtimeClass:
  name: runc
  create: false
```

The `name` key points at the class that you created, and on Amazon EKS `create: false` stops the chart from creating one of its own. After saving the file, install or upgrade the sandbox chart. If this is an existing EKS install, that upgrade removes the `gvisor` class, so finish with the sessions that use it first.